Getting automatic refusal retries from a Claude SDK depends on the call path as well as the client configuration. The request has to go through one of the SDK's beta Messages methods, which in Python means a call like this one:

```python
response = client.beta.messages.create(
    model="claude-opus-5-5",
    max_tokens=1024,
    messages=[{"role": "user", "content": "What causes a memory leak in C?"}],
)
```

Here `client` must already have been built with the retry middleware and its list of fallback models. The middleware, currently in beta, is called client-side fallback.